An operating partner at a buyout firm has two proposals on her desk. One portfolio CEO is pitching a customer-facing chatbot that would look impressive at the annual meeting, and a controller at another company wants to automate invoice handling. She needs a way to decide which gets her time.

The ai-readiness skill (titled Portfolio AI Readiness) in the private-equity plugin of Anthropic's financial-services GitHub repository gives Claude a rule for this: "Rank by dollars, not excitement." Its illustration is that a boring accounts payable (AP) automation saving $400k at a $40m revenue company beats a flashy customer-facing chatbot every time.

In practice, the skill stacks every opportunity from every company into one list. Dollar impact comes first among the ranking criteria, measured as annualized EBITDA contribution (cost out plus revenue lift, net of tool cost), followed by speed to value and probability.